A front-end developer built a design system on claude.ai/design with several interactive pages showing components in action. After moving it to Claude, he opens one of those pages and sees raw code. He suspects the move broke something.

Nothing is broken. A design system moved from standalone Claude Design keeps its files as they were, and Claude can use it right away. Its page in Claude shows only the overview and files, and pages in the design system show as code instead of running.

If he wants to preview and edit sections, people who can edit the design system see "Finish setting up," which asks Claude to reorganize the files. That step can't be undone, and his interactive pages may not come back as they were, so he should download a copy from the standalone version first.